**Tool confirmation in Claude Managed Agents: a textbook account for PHP**

A permission policy governs whether an agent's tool call proceeds or waits for the client application. Under the `always_ask` policy, calls wait for a decision. Under `auto`, a call waits when the policy arrives at no determination. The client learns of the pause from the session's event stream: an `agent.tool_use` or `agent.mcp_tool_use` event arrives with `$event->evaluatedPermission` set to `'ask'`. A handler should test both event types.

The reply is itself an event, called a tool confirmation. It names the paused call by that event's ID and carries a result of `allow` or `deny`. In the PHP SDK it is sent through the beta method `events->send()`. The code below assumes SDK 1.0.0 or later, since earlier versions require a `type:` argument on most `::with()` calls.

```php
use Anthropic\Beta\Sessions\Events\ManagedAgentsUserToolConfirmationEventParams;

$client->beta->sessions->events->send(
    $session->id,
    events: [
        ManagedAgentsUserToolConfirmationEventParams::with(
            result: approve($event) ? 'allow' : 'deny',
            toolUseID: $event->id,
        ),
    ],
);
```

`approve()` is the developer's own function. It can put the question to a person or apply a rule. If no one is watching the run, the answer should be `deny`, and a client should never answer `allow` to every paused call.

A session that is waiting on the client reports it with a `session.status_idle` event whose `$event->stopReason->type` is `requires_action`. Idle with that reason does not mean the work is over, and the loop has to go on reading. An idle event justifies a `break` only with a different stop reason:

```php
if ($event->type === 'session.status_idle' && $event->stopReason->type !== 'requires_action') {
    break;
}
```